# Briefing: Claude for Healthcare for pharma and research teams

**What it is.** Claude for Healthcare is an Anthropic plugin, kept in the GitHub repository `anthropics/healthcare`, that bundles healthcare skills. A skill is a procedure that Claude reads. Two of the skills name pharma or research as an audience.

**For pharma.** The `clinical-trial-protocol` skill writes clinical trial protocols. It handles both devices and drugs, and the plugin's README describes the protocols it generates as "FDA/NIH-compliant."

**For research.** The `clinical-note-extract` skill, which is listed for providers as well as researchers, extracts structured data from clinical notes. It does so with span-level provenance, meaning that extracted data is tied to the span of note text it came from.

**Connected servers.** Clinical Trials and PubMed are among the plugin's five hosted MCP (Model Context Protocol) servers, alongside CMS Coverage, ICD-10 Codes and NPI Registry. All five are connected through `.mcp.json` and require no setup.

**Installation.** Both skills arrive in the same bundle, which takes two commands:

```
/plugin marketplace add anthropics/healthcare
/plugin install healthcare@healthcare
```

**Limits.** The README labels the whole plugin experimental. Everything in it is under active development and is supplied as-is for evaluation against test or sandbox systems. The README's word "compliant" for the protocols sits beside its statement that the plugin is not validated for clinical use and is not a medical device. Qualified human review is required before the plugin's output drives any patient-care or coverage decision.